**Q: In Agent Battle's bot server, I assume the browser view of the bot and the HTTP API share one port. Right?**

No, they use two ports. In the Agent Battle workshop (anthropics/cwc-workshops), the file `bot.js` runs three things together: the mineflayer bot itself, an Express HTTP API on port 8088, and a viewer on port 3007. Requests such as `GET /state` and `POST /action` go to 8088. To watch the bot move, for example as it walks to a tree and punches it, open http://localhost:3007. The bot connects to the Minecraft server under the name "claude". Everything starts with a single command from the `bot` directory:

```bash
node bot.js &
```